**Telling finished work from open work**

An event planner named Owen has Claude handling the venue comparison, the guest list and the catering budget in one place. He keeps a sticky note of which jobs are finished, and he worries that a finished job can't be picked up again when the client changes the headcount.

His Cowork project tracks this for him. When the organization deploys Claude Desktop with its own model provider and has turned on the project coordinator, a project has threads, where pieces of work run. Once a thread's work is done, Claude marks the thread as resolved.

Resolved isn't final. Owen can reopen the catering thread from its menu to revise the numbers. A resolved thread also opens by itself when there is something new in it.